`AnthropicBedrock` is the Anthropic Python SDK client for the `InvokeModel` API on Amazon Bedrock's `bedrock-runtime` endpoint. It has a sibling class, `AnthropicBedrockMantle`, which is the one to use with the `bedrock-mantle` endpoint. The two classes are imported from the `anthropic` package, and both get their dependencies from `pip install "anthropic[bedrock]"`.

```python
# InvokeModel API on bedrock-runtime
from anthropic import AnthropicBedrock

# bedrock-mantle endpoint
from anthropic import AnthropicBedrockMantle
```